**Q: New to this API. Which events show LTI launches, and can I tell a started launch from a finished one?**

Two activity types in the Claude Compliance API feed cover LTI launches, one for each stage. `lti_launch_initiated` (the `LtiLaunchInitiated` object) is recorded when an LTI launch was initiated. `lti_launch_success` (the `LtiLaunchSuccess` object) is recorded when an LTI launch completed successfully. The `type` value is therefore how you separate a started launch from a finished one. Neither object adds fields of its own beyond `actor` and the optional `id`, `created_at`, `organization_id` and `organization_uuid`. Filter for both in a single request:

```
GET /v1/compliance/activities?activity_types[]=lti_launch_initiated&activity_types[]=lti_launch_success
```